**Q: Fewer tokens always means a smaller bill, doesn't it? Our shared instructions for Claude Sonnet 4.6 run about 950 tokens and go out all day long.**

A: Not always. Claude Sonnet 4.6 has a minimum cacheable prompt length of 1,024 tokens, so a 950-token prompt isn't cached and is billed as regular input on every call. Expanding it to reach the minimum lets later requests be served by cache reads, which cost much less than uncached input tokens, so the longer prompt can be cheaper overall. The reasoning fits your case because two conditions hold: the prompt is reused often, and it falls only slightly short of the model's minimum.